Code can reach production from several places: it may live on GitHub, sit in a local directory, be packaged as a Docker image, or begin as a one-click template. A cloud provider in the Claude Marketplace says it can ship from any of those four, with TLS (Transport Layer Security, which encrypts connections) handled automatically. The provider making this claim in its listing is Railway.